**Where can I see how much Claude I have left this week? I'm on Claude for Government.**

Sign in to the Claude for Government web portal in a browser and open the **Usage** tab. It shows how much of your allowance you have used and when it resets.

If you run Claude Desktop 4.23118.0 or later, you can also check from inside the app by going to **Settings > Usage** and looking under **Your usage limits**. The labels there differ from the window names: **Current session** is your 5-hour window, and **Weekly limit · All models** is your 7-day window. For your question about the week, the second figure is the one to read.